A security analyst at a university press is filling in a risk register before staff on the Claude Enterprise plan start handing multi-step tasks to Claude. One row asks whether text planted in a web page or document could redirect the AI. A colleague suggests marking it "eliminated" because the vendor has built defenses.

That entry would be wrong for Cowork. Anthropic has implemented safety measures for Cowork, including model training and content classifiers, but the risk of prompt injection attacks, which is the threat that row describes, remains non-zero. This holds on both Team and Enterprise plans.

The analyst records the risk as still present and lists four practices for Cowork users: avoid granting access to files with sensitive information, monitor Claude for suspicious actions, limit browser and web access to trusted sources, and report suspicious behavior immediately.